A reset script at an e-bike parts retailer clears optional settings by sending `None` for each one. It removes the spending cap from the catalog-checking agent's nightly job without trouble, yet one tool-related setting answers with a 400 error.

That setting is `async_tools` on a scheduled deployment in Claude Managed Agents (beta). It determines whether the sessions the deployment starts run with async tools, which can add runtime and token costs to each run. The values are `{"type": "enabled"}` and `{"type": "disabled"}`, set on create or update, and `null` is rejected with a 400 error. In the Python SDK:

```python
# Turn on
client.beta.deployments.update(deployment.id, async_tools={"type": "enabled"})

# Turn off
client.beta.deployments.update(deployment.id, async_tools={"type": "disabled"})
```

Sessions copy the value at startup, so either change shows up from the next run. Enabling also triggers a check of the agent's models and fails with a 400 error if one lacks support.